# Installation Settings and Shares in the Claude Organization Plugins API

In Anthropic's organization Plugins API, a Plugin is owned either by the organization or by a member, and the kind of owner decides which endpoint describes the Plugin's audience. An organization-owned Plugin has installation settings. A member-owned Plugin has shares. Each has its own listing endpoint.

| | Installation settings | Shares |
|---|---|---|
| Applies to | Organization-owned Plugins | Member-owned Plugins |
| Listing endpoint | List Plugin Installation Settings | List Plugin Shares |
| Method and path | `GET /v1/organizations/plugins/{plugin_id}/installation_settings` | `GET /v1/organizations/plugins/{plugin_id}/shares` |
| What an entry records | Which members the Plugin is for | A share that the Plugin's owner has given |
| Order of results | Most recently created first | Most recently granted first |

The two differ in how finely they address people. An installation setting is made for the whole organization or for one RBAC Group. A share has three possible recipients: every member of the organization, an RBAC Group, or a single member. Only the share can therefore name an individual.

Both lists put the newest entry at the top, but they measure recency by different events. Installation settings are ordered by when they were created, and shares by when the owner granted them.

The split by ownership extends beyond listing. All three installation settings endpoints, which list, set and remove a setting, work on Plugins that the organization owns. The shares endpoint is the counterpart for Plugins that belong to a member, and it reports the shares that the member has handed out.